To see which firings of a Claude Managed Agents scheduled deployment (beta) failed to create a session, list its run records with the error filter on and read each error's type and message. In the TypeScript SDK this is done with `client.beta.deploymentRuns.list`:

```typescript
for await (const run of client.beta.deploymentRuns.list({
  deployment_id: deployment.id,
  has_error: true,
})) {
  console.log(run.created_at, run.error?.type, run.error?.message);
}
```

Python spells the call `client.beta.deployment_runs.list(deployment_id=deployment.id, has_error=True)`; leaving out `has_error` returns all runs, where successful ones expose `run.session_id`. Over HTTP the same query is `GET /v1/deployment_runs?deployment_id=...&has_error=true`.